Two different needs come up when working with Claude in a spreadsheet. One is bringing in context from outside the workbook, for example from S&P Global, LSEG, or Daloopa, and the feature for that is called a connector. The other is applying a reusable recipe for a task, and the feature for that is called a Skill. Claude for Excel, the add-in available on Pro, Max, Team, and Enterprise plans, supports the two of them.